**Each step in my Claude API support agent is quick, yet a ticket takes ages because the loop goes around so many times. How do I cut the round trips?**

Four levers reduce the number of model calls in an agent loop. Prefetch what the application already knows, such as the logged-in customer's record, so Claude doesn't need a call to ask for it. Return more per tool call. Move steps that don't need the model into ordinary code. Consider programmatic tool calling as well. Two of these carry a cost in time: a prefetch can delay the first visible output, and bigger pages of results add input tokens. Count a change as a win only after your eval shows quality held and timing shows the wait fell.